After roughly two days, a Claude Code cloud environment can run its setup script again even though nobody edited it, because the saved snapshot has expired. Changing the script, or the list of network hosts the environment allows, triggers a rerun too. These are examples of events that rebuild the environment cache, the snapshot of installed dependencies and tools that later sessions start from.